A real estate agent, Tomás, moves around all day. He drafts listings on the office computer in the morning, checks contract wording in a browser at a client's house, and wants to ask quick questions from his phone between showings. He has no interest in writing code and wonders which Anthropic offering would follow him across those devices.

A Claude paid plan fits his routine. Subscribers to Claude paid plans get access to Claude on the web, on desktop, and on mobile, which matches the three places where Tomás works. He signs up for a paid plan and chats with Claude from whichever device is at hand.

He does not need the Claude Console, Anthropic's developer platform for API keys. The Console is a separate product for building applications and integrations, and Claude API usage is billed separately from a paid plan.